**How Claude Code validates `managedMcpServers` entries**

`managedMcpServers`, the managed setting that provides remote MCP servers to all Claude Code users on v2.1.259 or later, is validated one entry at a time. An entry loads only if it passes every check, such as having an `https://` URL and no `command` member. An entry that fails any check is dropped, and Claude Code records a notice that can be read with `/status`. The other entries still load. A Claude apps gateway applies the same checks when it boots.